The Anthropic API does not support ad hoc deletion of data for paid API customers. Ad hoc deletion here means removing particular data on demand, such as one individual conversation that was already sent through the API. A paid API customer who wants a specific past request erased therefore has no supported one-off way to get that done. Anthropic publishes separate information on its data retention practices for customers who want to understand how such data is kept.